**Q: What does a successful response look like when I list project collaborators through the Claude Compliance API? I'm mocking it for tests.**

A 200 response from `GET /v1/compliance/apps/projects/{project_id}/collaborators` has this shape:

```json
{
  "data": [
    {
      "granted_at": "2019-12-27T18:11:19.117Z",
      "role": "admin",
      "type": "user",
      "user_id": "user_id"
    }
  ],
  "has_more": true,
  "next_page": "next_page"
}
```

The `data` array holds the collaborators, here a single individual user with the `"admin"` role. The `has_more` boolean says whether more records exist, and `next_page` is the token for fetching them. For fuller test coverage, also mock the `"group"`, `"organization"` and `"organization_role"` types, and allow for null in both `user_id` (a deleted account) and `next_page`.